A developer in a Claude for Enterprise organization with Zero Data Retention (ZDR) may be able to use Claude's browser extension on its own, yet find it unavailable from within Claude Code. That is the expected behavior of Claude in Chrome under ZDR. Use outside Claude Code depends on the organization's permission, and ZDR does not cover that use.